Three to five sources of growth, sized with specific numbers and given timelines and milestones, make up one block of newly written analysis in the DOCX equity research report. Claude is told to cite specific data from Task 2's financial model in it and to write between 800 and 1,200 words. The block appears under the heading Key Growth Drivers and is the last listed step of Phase C in Task 5 of Anthropic's initiating-coverage skill.